# Decision guide: send Claude the slide deck PDF, or convert it to text first?

Developers who use the Claude API with slide decks have two routes. The Claude Cookbook recipe "Working with charts, graphs, and slide decks", published March 3, 2024 and written with `claude-sonnet-5-5` in its Python code, covers both.

**Send the PDF directly when** you are getting started and the material fits in one request. For some use cases this route performs best. It has two named drawbacks, a cap on pages per request and trouble with embeddings, and the checks below address each.

**Count pages across all files.** According to the recipe, a request may hold no more than 100 pages, summed over all of the documents supplied, not per file. Two decks of 60 pages each add up to 120 and would exceed it. The recipe says the intention is to raise this limit over time.

**Convert to text when** the slides are part of RAG (retrieval-augmented generation, which finds content through embeddings). Multimodal PDFs, which mix text and visuals, can cause problems once they are introduced into embeddings. The recipe's answer is to have Claude look at the deck and write a text version of it, called a narration.

**Prefer Claude's vision to ordinary extraction for the conversion.** Text produced through Claude's vision capabilities is a much higher quality representation of the deck than normal PDF text extraction allows.

**Know what the text version gives you.** A narrated deck works in any text-only workflow, vector search included. The recipe rates its own narration as pretty good but far from perfect, so the text may not match the slides in every detail.

| Situation | Route |
|---|---|
| First experiment, 100 pages or fewer in total | Direct PDF |
| RAG or vector search | Narration |